**Buttons not to click twice in the Research Desk workshop**

**Create your agent** and **Staff the desk** are the provisioning buttons of Anthropic's Research Desk workshop for Claude Managed Agents, and the presenter notes warn against clicking either again after the prep done the night before. Re-running them works, but it creates duplicate resources and a fresh memory store, which orphans the notes seeded during prep. Presenters should open the head of research agent in the Console and show its versions instead. In Act 6 they should click **Run now** on the existing deployment rather than create a second one.